A medical librarian wants Claude to reach the research literature, trial listings and reference data for coding and coverage. She has no engineer available to stand up or configure any services.

The Claude for Healthcare plugin, in the GitHub repository anthropics/healthcare, connects five hosted MCP (Model Context Protocol) servers, which link Claude to outside services. They are:

- CMS Coverage
- ICD10 Codes
- NPI Registry
- Clinical Trials
- PubMed

The README describes them as "Hosted, no setup". They are referenced from the plugin's `.mcp.json` file, so they come connected with the plugin, and the librarian has nothing to host herself. Her part is installing the plugin:

```bash
/plugin marketplace add anthropics/healthcare
/plugin install healthcare@healthcare
```